**`getWeather, err := toolrunner.NewBetaToolFromJSONSchema(...)` in Go**

`toolrunner.NewBetaToolFromJSONSchema` builds a tool from a name, a description and a handler, which is the function run when Claude calls the tool. It returns the tool and an error, and Anthropic's example tests `err` immediately. The tool is meant for the Claude Go SDK's tool runner, a beta helper. The constructor lives in `github.com/anthropics/anthropic-sdk-go/v2/toolrunner`, while the client comes from `github.com/anthropics/anthropic-sdk-go/v2`.

```go
getWeather, err := toolrunner.NewBetaToolFromJSONSchema(
	"get_weather",
	"Get the current weather in a given location.",
	handler,
)
if err != nil {
	log.Fatal(err)
}
```